# Troubleshooting the Compliance API's List remote sessions call

These entries cover `GET /v1/compliance/apps/sessions/remote`, which lists Cowork sessions that run in Anthropic-managed cloud environments.

## A 403 with `organization_compliance_restricted`

When `error.details` carries this `error_code`, an organization's compliance settings do not allow its remote sessions to be listed through the Compliance API. The organization may be one that the request covers, or it may be the key's own. The error does not reveal which, and the response holds no sessions at all, not even those of the other organizations.

## A 400 when filtering by project

Two causes produce a 400 with `project_ids[]`. Either one of the IDs belongs to a project whose `is_coordinated` is not true, or the selected projects together hold more than 5,000 sessions. Check the filter's other rules too: at most 10 IDs, exactly one organization, and no `user_ids[]` in the same request.

## New sessions missing from a poll

A poller built on `created_at.gte` or `created_at.gt` can skip sessions, because a session may join the list a while after its `created_at` and land behind entries already returned. Begin each window well before the previous poll started, and remove repeats by `id`. Some late sessions escape even an overlapping window; a request without time filters lists those.

## Activity slightly older than requested

`updated_at.gte` and `updated_at.gt` select sessions with transcript activity since an RFC 3339 time, and they may also include sessions active shortly before it. Such entries are expected. Both parameters work only together with `order_by=updated_at`, so confirm that the sort key is present:

```http
GET /v1/compliance/apps/sessions/remote?order_by=updated_at&updated_at.gt=<RFC 3339 time>
```